**Does WebFetch really sit for a whole minute when a site doesn't answer?**

*My Claude Code session used to stall for ages on dead sites. Is it still a minute or more, and can I tune it?*

That figure describes the older behavior. Claude Code 2.1.336, released December 3, 2026, improved the WebFetch tool so that it gives up once a site has sent no data for 30 seconds. Before that release the wait was a minute or longer.

The limit is adjustable through the environment variable `CLAUDE_CODE_WEBFETCH_SILENCE_MS`. Give it a different value to change how long WebFetch tolerates silence from a site, or set it to 0 to switch the limit off:

```
CLAUDE_CODE_WEBFETCH_SILENCE_MS=0
```

Run `claude --version` to see whether your installation is 2.1.336 or later.